Right after compacting a conversation, the most recent call in an application's log may be the compaction request itself. Re-sending that call with `max_tokens: 0` to hold Claude's 5-minute prompt cache open fails with a rejection from the Claude API. The cause is the top-level `compaction` parameter that compaction on demand puts in the request, which is not accepted together with `max_tokens: 0`. Keep-alive logic should skip any saved request carrying that parameter.